Sam's company switched on an add-on for all its members on claude.ai, and it showed up in his terminal without any effort from him. He assumed the reverse was true too, and was puzzled when something he installed on his laptop never appeared in his account.

A claude.ai account is a separate source of Claude Code plugins, alongside marketplaces. It delivers every plugin you turn on for the account and every plugin your organization turns on for its members. In a terminal session, these sync in the background each time you start Claude Code while signed in with that account. In Cowork sessions, they download when the session starts.

The flow runs one way. Plugins installed with `/plugin` or `claude plugin install` stay on that machine and aren't added to the claude.ai account. To have a plugin arrive through his account, Sam turns it on for the account itself.